**Which starting view should I pick when initializing the Zoom Meeting SDK's Client View on the web? I haven't set up anything special in the browser environment yet.**

Choose speaker view. The zoom-meeting-sdk-web-client-view skill in the partner-built Zoom plugin for Claude recommends setting `defaultView: 'speaker'` in `ZoomMtg.init()`, the call that initializes the SDK before you join a meeting:

```javascript
ZoomMtg.init({
  leaveUrl: '/meeting-ended',
  defaultView: 'speaker',
  success: () => {
    console.log('SDK initialized');
  }
});
```

This recommendation has a condition. It applies unless you have the SharedArrayBuffer/gallery-view prerequisites fully configured. Since you haven't set those up, `'speaker'` is the value that the skill prefers for your case. The option belongs in `ZoomMtg.init()`, which runs before `ZoomMtg.join()`.